**`agents/analyzer.md` in skill-creator is the file that runs the blind head-to-head between two outputs, correct?**

No, the blind head-to-head belongs to `agents/comparator.md`. The skill-creator skill, in Anthropic's claude-plugins-official GitHub repository, gives `agents/analyzer.md` a different job: it describes how to analyze why one version beat another. The comparator file covers blind A/B comparison between two outputs, while the analyzer file is about explaining the reasons behind a win. Both sit in the `agents/` directory next to `agents/grader.md`, and all three are instructions for specialized subagents. Claude is told to read `agents/analyzer.md` when it needs to spawn the subagent for that analysis.